**Answers arrive, but no quotes**

An app sends a signed lease to the Claude API as a PDF with citations turned on. Claude responds to questions about the lease, yet no citation appears. The cause is that the PDF is a scan of the paper lease and holds no text to quote. Images behave the same way: Claude can discuss them, but the answers have no quotes for verification. The limit comes from the citations feature, which works only on text.